**☰ > File > Exit before removing Claude Desktop on 3P**

**☰ > File > Exit** quits Claude Desktop, and every signed-in user selects it before the standard Claude Desktop on third-party (3P) package is removed from a Windows device. The removal doesn't close an open app, and provisioning the offline package then fails. The administrator lists the `claude` processes, goes on only when none appear, and repeats the check right before the removal.

```powershell
Get-Process -Name claude -ErrorAction SilentlyContinue
```